**Q: I'm filling in a three-statement model where the template already comes with the company's numbers. Do I still need the SEC filings reference file?**

No. The SEC Filings Data Extraction Reference, `references/sec-filings.md`, is meant only for model templates that specifically require pulling data from SEC filings, meaning 10-Ks and 10-Qs. When a template provides its data directly, or draws on other data sources, the file isn't needed. It belongs to the 3-statement-model skill inside the model-builder agent plugin in Anthropic's GitHub repository anthropics/financial-services, at `plugins/agent-plugins/model-builder/skills/3-statement-model/references/sec-filings.md`. In your case the template supplies the figures, so you can leave it aside.